A fitness-coaching app built on Claude has gone through five tuning rounds when its developer discovers that the grader was failing correct workout plans. He fixes it, re-scores the stored outputs of every variant, and is about to save the new grades over the old.

The Claude API hill-climbing workflow (`/claude-api hillclimb`) puts a comparison ahead of that overwrite. Old and new grades are set side by side to answer two questions: how many cases moved, and did the ranking of variants change? If the previous best variant is still the best and its lead over the baseline held, the loop carries on. If the ranking flipped, or the lead collapsed to noise, the earlier rounds were tuned to the wrong signal. In that case the workflow calls for showing the before/after table and proposing that the loop restart from baseline.